Priya, a freelance translator, tried to pay for Claude and saw her card declined. She went through her inbox looking for an explanation from Anthropic and found nothing that named a cause.

The party that can explain a decline is the issuing bank, meaning the bank that gave her the card. Anthropic does not receive detailed information from issuing banks about the specific reason for a decline, so it can only point to common causes such as a billing address mismatch or insufficient funds.

Priya should contact her issuing bank directly and ask why the payment to Anthropic was declined. The bank may be able to give her additional information that helps her fix the problem. If she has also worked through the other common causes and the payment still fails, Anthropic's support team can assist further.